# Choosing between `cloud` and `self_hosted` environments in Managed Agents

Claude Managed Agents offers two values for an environment's `config.type`. The questions below show which one fits.

**Who should run the container?** Pick `cloud` to have Anthropic run it. Pick `self_hosted` when bash, file operations and code should execute in your own container, with filesystem contents and sandbox egress remaining in your environment. Self-hosting moves tool execution only; Anthropic's orchestration layer continues to run the agent loop.

**Are you prepared to manage capacity?** A self-hosted environment's whole configuration is `{"type": "self_hosted"}`. You will find no pool, capacity or networking setting in it, because you handle those on your side.

**Is the goal to route web searches through your own network?** Self-hosting will not do that. Whichever type you choose, `web_search` and `web_fetch` execute on Anthropic's servers. The controls for them are in the agent toolset: disable the tools, or set `allowed_domains` / `blocked_domains`.

**Do you expect tool results to stay local?** They do not. The model needs to see results, so the inputs and outputs of tools reach Anthropic's control plane even when the tools ran on your machines.

**How much changes for the code that starts sessions?** A session names the environment with `environment_id=env_...` in the same way for both types. The extra work comes before that: you create the environment with the `self_hosted` config, generate an environment key, and keep a worker running through the SDK's `EnvironmentWorker.run()` or the CLI's `ant beta:worker poll`.